Parcel lockers in an apartment complex are managed by a Rust utility whose entry point is an ordinary blocking `fn main()` that returns nothing. Its maintainer wants Claude to word the pickup reminders and wonders how the call fits into that function.

In the Anthropic Rust SDK, creating a message through the Claude API is asynchronous and can fail. The call is therefore followed by `.await?`, and it runs in an async `main` that carries the `#[tokio::main]` attribute, returns `anthropic::Result<()>`, and finishes with `Ok(())`:

```rust
use anthropic::{
    Client,
    types::messages::{MessageCreateParams, MessageParam, Model},
};

#[tokio::main]
async fn main() -> anthropic::Result<()> {
    let client = Client::from_env()?;
    let params = MessageCreateParams::builder()
        .model(Model::ClaudeOpus5_6)
        .max_tokens(1000)
        .messages([MessageParam::user("Write a friendly parcel pickup reminder.")])
        .build();
    let message = client.messages().create(params).await?;
    println!("{}", message.text());
    Ok(())
}
```

The project needs Tokio as a dependency: `cargo add tokio --features macros,rt-multi-thread`.